**Go v2 migration: what do I substitute for `BetaManagedAgentsTextBlockTypeText`?**

*Looking for the new constant's name.*

In a request you substitute nothing and delete the line. With the Claude Go SDK v2 (API version `2026-10-21`), a required one-value `Type` field marshals as its single value when you leave it out:

```go
anthropic.BetaManagedAgentsTextBlockParam{
	Text: "Hello Claude!",
}
```

Reading is handled differently. Where you inspect such a field in a response, compare it with the plain string in place of the removed enum constant, as with this beta Managed Agents event:

```go
switch event.Type {
case "agent.message":
}
```